Dana, an IT administrator at a game studio, pushed a setting that should send Claude Code's own processes through the studio's mandatory startup script. Nobody reported an error, but on some laptops the script never runs.

The installed version is worth checking first. `CLAUDE_CODE_PROCESS_WRAPPER`, the variable that names a corporate launcher, requires Claude Code v2.1.208 or later; earlier versions ignore it and start every process unwrapped. The equivalent `processWrapper` setting requires v2.1.210 or later, and earlier versions treat it as an unknown key, apply no launcher and report no error. A quiet rollout therefore proves nothing.

After deploying either form, Dana should confirm that the running version applies it. Running `/status` in a session shows a Self-exec entry with the resolved launch command and warns when the running background service doesn't match it, and `claude daemon status` prints the same information from the shell.